**How to chase Airwallex invoices with the invoice-chase skill**

These steps follow the instructions that the invoice-chase skill, part of Anthropic's Small Business plugin, gives Claude when Airwallex is connected.

1. **List the open invoices.** Call `list_billing_invoices` with both filters:

   ```
   status: FINALIZED
   payment_status: UNPAID
   ```

   Filtering on payment status alone is not enough, because `VOIDED` invoices still report `UNPAID`; the status filter drops them. Each row carries `amount_due`, `currency`, `due_at`, `days_until_due`, `billing_customer_id` and the `hosted_url` pay page.

2. **Tie each invoice to the ledger.** The `number` that Airwallex assigns, in the form `INV-XXXX-0002`, matches nothing in the owner's books. Use the ledger invoice number in `metadata` when the invoice was created with one. Otherwise match by customer plus amount plus due date, getting the name and email from `retrieve_billing_customer` on `billing_customer_id`.

3. **Choose the pay link.** `hosted_url` is present only for `CHARGE_ON_CHECKOUT` invoices. A bank-transfer invoice, marked `OUT_OF_BAND`, may carry only `pdf_url`, which is used when no hosted page exists.

4. **Route the reminder through mail.** Airwallex Billing has no API to email an invoice, so the reminder goes out through the mail connector, or comes back as copy, with the link in it.

5. **Create a link only on request.** For an invoice that exists only in the ledger, the owner can ask for an Airwallex pay link. Claude calls `create_payment_link` with `title`, `amount`, `currency`, and `reference` and `metadata` set to the ledger invoice number, and leaves out `shopper_email`. The link is created inside the batch approval and never on its own.